**Q: Finance team here. What would an AI pilot do for us?**

According to Anthropic's Enterprise AI Transformation Guide, finance functions use agentic tooling to do three things: streamline analysis, automate reporting and improve forecasting accuracy. The example of such tooling that the guide names is Claude for Financial Services. Finance is one of the five functional areas that Anthropic lists as key and popular choices for pilot projects, alongside engineering, legal, marketing and customer support. The guide adds that each function's opportunities depend on the company's current pain points and its potential for sustained improvement.